**Four threads are running in one budgeted Claude Managed Agents session. What's the worst case for going over?**

Enforcement is a gate checked before each model request: if consumed list cost has reached the cap, that thread pauses. A request already allowed through runs to completion, even when it is the one that crosses the cap. The overshoot from model requests is therefore at most one request per running thread, up to four in your case.

Async tools are the exception to that bound. Scripts and calls still open at the cap can continue, so the cost can go further past it. Read the session budget as a limit on new work, not an exact stopping amount, and leave headroom when you choose the value.